With `max_tokens` set to 12000 on Claude Opus 4.6 (`claude-opus-4-6`), a thinking budget of 8000 is valid and a budget of 12000 breaks the rule, because the budget has to be the smaller number unless interleaved thinking is in use. The gap leaves space for the answer. The 8000 figure is something Claude aims at rather than a hard limit, and it refers to the complete thinking, however short the returned summary is. The field holding that figure is `budget_tokens`, part of the Claude API's legacy manual extended thinking (`"type": "enabled"`), which Claude 4.7 and later models refuse with a 400 error.